Maintainers of an open-source image library built a bug-fixing agent on the Claude API. Each test prompt was assembled from a closed issue, after triage, so it includes the name of the failing test and the file where the fault sits. The agent scores well, and the maintainers read that as proof it can track bugs down.

The score does not show that. When a diagnose-or-fix eval case already includes the log line, the failing test's name or the file, the investigation has been handed over in the prompt. The eval then measures whether the model can read a hint rather than find one.

The maintainers should review how much each prompt gives away and strip out what triage added. What remains is a plausible user report, such as "thumbnails come out rotated," and the agent retrieves the details itself.